**Q: WSL. `claude` gives `cannot execute binary file: Exec format error`. Why?**

You're on WSL1 and have hit a known regression in the Claude Code native binary, tracked as issue #38788 at https://github.com/anthropics/claude-code/issues/38788. The binary's program headers changed, and WSL1's loader can't handle the new form.

Converting your distribution to WSL2 is the cleanest fix. Run this from PowerShell, replacing `<DistroName>` with your distribution's name:

```powershell
wsl --set-version <DistroName> 2
```

If you have to remain on WSL1, you can work around the error by launching the Claude Code binary through the dynamic linker, `/lib64/ld-linux-x86-64.so.2`, using a `claude` shell function in `~/.bashrc`.